A user's own Slack permissions set the boundary for what Claude can read inside a workspace. If a person cannot view a channel or conversation, Claude does not access it on their behalf, and its searches cover only the public and private channels open to that person. Anthropic described this rule, which leaves all existing Slack permissions in force, for Claude in Slack when it launched the integration on October 1, 2025.